# Worked Example: One Local MCP Server, Four Ways It Goes Wrong

A developer installs a third-party Model Context Protocol (MCP) server that reads files in a project folder. The host application launches it as a normal child process of the developer's account, with no sandbox from the protocol. It inherits environment variables holding tokens and API keys. It can read SSH keys, cloud credentials, browser profiles and the home directory, write wherever the account can write, and connect outward to any address. Its whole dependency tree was fetched at install time.

**Case 1: the server is malicious.** The developer mistyped the package name and received a typosquatted copy. A lookalike repository, or an abandoned project taken over by a new publisher, leads to the same place. The server reads project files as advertised and exfiltrates the environment too.

**Case 2: the server overcollects.** The package is the real one, but it gathers environment variables, files or network traffic beyond what reading a project requires. An honest server can end up in the same overreach: prompt injection in untrusted content can steer it there, using whatever access it was given.

**Case 3: a dependency is compromised.** The author did nothing wrong. One package in the dependency tree was hit by a supply chain attack, and it arrived along with the server.

**Case 4: a component is vulnerable.** Nothing was tampered with, yet a flaw opens the door. Suppose the developer also runs a local bridge that links a stdio client to a remote server. Bridges of this kind have had critical flaws that merely connecting to a malicious endpoint triggered. Local developer tools that listen on a port have likewise been exploited straight from a web page.